**Customer, then orders, then shipments, then carrier**

A lookup that moves from a customer record to orders, shipments and a carrier status takes a separate round trip per step under standard tool use in the Claude API. Every step adds waiting time and leaves its result in Claude's context as tokens, even though most of that data has no further use after the next call is made. For long chains of this kind, the recommended alternative is to let Claude script the calls in the code execution container, which is programmatic tool calling.